**Q: New to this. For the self-hosted sandbox demos in anthropics/claude-quickstarts I ran `cp .env.example .env`, which I thought was all the key setup needed. But `./start.sh` says `set ANTHROPIC_ENVIRONMENT_KEY`. Isn't copying the file enough?**

A: It isn't. `start.sh` prints that message when the environment key is neither in `.env` as an uncommented line nor exported in the shell you launched it from, and the example line in `.env.example` is commented out. You mint the key yourself in the Console: Environments, then the environment `ant apply` created, then Keys. Add it to `.env` on an uncommented line:

```
ANTHROPIC_ENVIRONMENT_KEY=...
```

Exporting the variable in that same shell also works. Then run `./start.sh` again.